Priya has run payroll for twenty years and does not write code. An engineer hands her a long document listing the logic pulled out of the company's aging payroll program and asks whether it is right. She wants to know why it came to her and where to begin.

The document is `BUSINESS_RULES.md`, produced by Anthropic's Code Modernization plugin for Claude Code. The plugin's README suggests that it be reviewed by a business expert per domain, which makes Priya the reader for the payroll rules, while an expert in another area would take that area's rules. The README also says where to start: with the P0 rules, which are the critical ones, and with the closing question list. Review matters because a model extracts the rules and two runs can differ. Reading the file is followed by the plugin's `modernize-review` command.